A freight broker's assistant waits on customs tariff lookups run as async tools. One lookup finishes, the code sends its result, and a 404 comes back. The developer wonders how to get the answer to Claude now.

The conversation is a Messages API message thread (beta header `message-threads-2026-08-12`), and the failed call was a continue request, which sends only new messages. First check the error code, shown here with the Python SDK:

```python
def error_code(e: anthropic.APIStatusError) -> object:
    body = e.body if isinstance(e.body, dict) else {}
    return ((body.get("error") or {}).get("details") or {}).get("error_code")
```

On `"thread_not_found"`, replay: send the whole conversation from your own copy, with `system`, `tools` and the tariff result, using `thread={"type": "create"}`. A create request accepts any result that a request without `thread` accepts, so the result can travel this way. The replacement thread can expire as well, so keep maintaining your copy.